**C# developer here: what does `client.beta.messages` mean for me?**

*Someone told me the Anthropic SDK's refusal fallback applies to `client.beta.messages`, but that isn't how C# members are cased.*

In C#, that path is `client.Beta.Messages`. It is the beta Messages client. Once registered, the built-in refusal-fallback middleware acts on requests sent through it: when one comes back with `stop_reason: "refusal"`, the middleware automatically resends it to a fallback model.

The spelling depends on the SDK language:

- C# and Go: `client.Beta.Messages`
- Java: `client.beta().messages()`
- PHP: `$client->beta->messages`
- Python, TypeScript and the remaining languages: `client.beta.messages`

Send the calls that need fallback through that client. A streaming request can still return the refusal to your code without a second send.